Working from a terminal, a developer on a travel-booking assistant tests prompts for several agency customers. She signs in once in the morning and isn't sure which workspace her afternoon test requests land in.

This matters for a platform offering Enterprise Frontier Safeguards (EFS), because a Messages API request uses the workspace that its credential acts on, and one sent through the wrong workspace can succeed without EFS. With CLI sign-in, CLI profiles settle the question. She signs in under a CLI profile for the intended EFS workspace, activates that profile, and then checks the result:

```bash
ant profile activate <profile>
ant auth status
```

Here `<profile>` is the name of the profile for that workspace. The first command makes it active, and `ant auth status` confirms the sign-in before she sends requests.